A data-engineering team prototyped a pipeline-debugging assistant with Claude Mythos 5.1 on the Claude API and is moving it to Claude Platform on AWS. Debugging sessions get long, so they depend on old context being summarized automatically.

That behavior is threshold compaction, and model support needs rechecking before the move. Claude Platform on AWS offers it in beta for both the Messages API and Managed Agents, but lists no Claude Mythos models for it. The list covers Claude Fable 5.2, 5.1 and 5; Claude Opus 5.6, 5.5, 5, 4.8, 4.7 and 4.6; Claude Sonnet 5.6, 5.5, 5 and 4.6; and Claude Haiku 5.5. Managed Agents there also supports Claude Haiku 4.5.

The team needs one of those models, for example Claude Opus 5.6. With the Messages API they opt in through a `compact_20260112` edit and the `compact-2026-01-12` header; with Managed Agents compaction is always on.